Claude in Academy is an organization setting on Claude's Team and Enterprise plans. It decides whether the organization's users can use Claude while they learn in Claude Academy, where they take courses and lessons. Two kinds of organizations can't get it even on those plans: those with a HIPAA-ready configuration, and those that run Claude through their own cloud provider.